A backend developer is writing the code that receives Claude's requests to double-click, hold keys, type shortcuts and drag the mouse. She wonders whether every action needs its own parser.

It does not need one for the outer layer. In the Claude Messages API, the computer toolset's tool use blocks, such as `ComputerDoubleClickToolUseBlock`, `ComputerHoldKeyToolUseBlock`, `ComputerKeyToolUseBlock` and `ComputerLeftClickDragToolUseBlock`, share one shape with six fields:

- `type`, which is `"tool_use"` (the default)
- `id`, a string matching `^[a-zA-Z0-9_-]+$`
- `caller`, the party that invoked the call
- `input`, whose type depends on the action
- `name`, the action, such as `"hold_key"` or `"key"`
- `toolset_name`, which is `"computer"`

She can parse these fields once, then branch on `name` to read `input`. A block named `"key"`, for instance, carries a `ComputerKeyInput`, while `"left_click_drag"` carries a `ComputerLeftClickDragInput`.